An event-planning app displays its venue, catering and music helpers as cards. An extra card keeps appearing for the coordinating agent, and the developer hides it by matching on the agent's name.

There is a field for this. The thread list of a Claude Managed Agents (beta) session includes the primary thread, whose `parent_thread_id` is `null`; every other thread is a child thread. The empty value appears as `None` in Python and `""` in Go, where the field is `ParentThreadID`. A second field, `workflow_run_id`, is `null` except on a workflow run's threads. This Python loop sorts all three kinds:

```python
for thread in client.beta.sessions.threads.list(session.id):
    if thread.parent_thread_id is None:
        print("primary", thread.status)
    elif thread.workflow_run_id is not None:
        print("workflow run thread", thread.status)
    else:
        print("other child thread", thread.status)
```

The app can skip the first branch to drop the coordinator's card.